How precise does your server-side unlink need to be? In Linked billing, a connection ties a customer's Claude organization to a user profile in your organization. Removing exactly one connection is possible only with a revocation request sent to `auth.claude.com`. If removing every connection that your app has on the profile is what you want, either route works, including `POST /v1/user_profiles/{id}/unlink`, the Claude API endpoint hosted at `api.anthropic.com`, which has no single-connection option. Both routes belong to Claude Platform OAuth, prerelease software that can change during its beta and might not suit production use.